No single discount describes prompt cache reads across all Claude API models, because three tiers exist. Paying one tenth of base input (0.1x) is the standard for a cache hit, meaning a read of a cached prompt prefix. One twentieth (0.05x) applies on Claude Opus 5.6, Opus 5.5, Sonnet 5.6 and Sonnet 5.5. The smallest fraction, one fortieth (0.025x), belongs to Claude Fable 5.2, Mythos 5.2, Fable 5.1 and Mythos 5.1. Any model outside those two lists falls in the standard tier.